Token counting and Message Batches on the Claude API accept the `anthropic-user-profile-id` header exactly as Messages requests do, with the end customer's `uprof_` user profile ID as its value. Batches come with one constraint. The header sent with a batch applies to every request inside it, so each Message Batch should contain the requests of a single end customer and no one else's.